Where should a developer look when an installer can't trade its identity token for API access? An escape-room chain's booking agent is stuck at that step on Kubernetes.

The installer here is the setup component of MCP tunnels on Claude Platform (research preview). It exchanges an OIDC JWT through your federation rule, and it fails in the same ways as any Workload Identity Federation exchange: subject, audience, issuer, JWKS or lifetime. The "Troubleshoot a failed exchange" guidance in the Workload Identity Federation reference applies unchanged.

Audience has a tunnels-specific catch. The Helm chart's default is `api.anthropic.com`, with no scheme. If the federation rule's audience is `https://api.anthropic.com`, set the chart value `api.wif.audience` to `https://api.anthropic.com` so the two match. The failed Job's output is available through `kubectl logs job/mcp-tunnel-setup -n mcp-tunnel`.